**The Source line in the MCP Inspector's Server Card section**

The **Source** line describes how the MCP Inspector web client obtained a connected server's Server Card, the static JSON description of a remote MCP server. It states whether the card was loaded from the source saved at import or from the reserved `<server URL>/server-card` location. It also gives the card's origin, either the same origin or every origin that a redirect passed through, along with whether the fetch used HTTPS, the time of the fetch, and the card's `ETag`. The line appears for Streamable HTTP and SSE connections in Inspector 2.21.0 and later.